**Code review question: a PR inserts a new subagent at the top of `predefined_agents`. The other lines are untouched, so is it safe to say their behavior won't change?**

Look for entries that have only an `id`, like this one:

```hcl
{ agent = { id = anthropic_beta_agent.researcher.id } }
```

With the Anthropic Terraform provider, such an entry gets the agent's latest version when it's first applied, and it stays there when the agent gets a new version. It takes the latest version again whenever its position in the list changes. Inserting an entry above it moves it, and so does removing one, so this PR can change the version that runs. An entry with a literal `version` stays pinned.